Who decides whether an agent has reached its target in a Claude Managed Agents session? With one feature, a separate grader makes that check by comparing the agent's work with a rubric, and it keeps checking until the target is met. The target result and its rubric are set for a session. This arrangement is called outcomes.